The cold-start interview of Anthropic's privacy-legal plugin asks how many privacy people the team has and whether there is a data protection officer (DPO), in-house or outside. It then asks who receives escalations, such as a data processing agreement (DPA) position above the user's approval threshold, a data subject access request (DSAR) with legal exemptions in play, a novel processing activity that doesn't fit the privacy impact assessment (PIA) template, or a regulator inquiry. The user names a person or role (GC, CPO, their boss) or says "I decide myself." That answer tells the plugin when to say "you can handle this" and when to say "loop in" someone.